**Catching the caveat that nobody mentioned**

Dana, a product analyst, has Claude Code work through long usage-metric investigations. She ends every session by typing "is there anything I missed?", and she sometimes forgets.

Claude Code's "You should know" feature fits this habit. It looks for one thing the user should know but might have missed, such as a tradeoff Claude chose without calling it out or a result that may be off. When it finds one, it shows a short note above the prompt input:

```text
  Heads up · There was a change to how folder sharing starts in June, which may have bumped usage metrics artificially.
  1: Learn more   2: Knew this already   0: Dismiss
```

The feature is a built-in plugin that is off by default and requires Claude Code v2.1.287 or later. Dana turns it on with `/plugin enable cc-plugin-you-should-know@builtin` at the Claude Code prompt.